On her first morning with Claude Desktop on 3P, an accounts clerk starts signing in and expects a browser tab with a password box. A system window listing her work account appears instead, and she asks the help desk whether something has gone wrong.

Nothing has. Her organization configured Claude Desktop to sign in to Microsoft Entra ID through the OS identity broker, the Microsoft sign-in component of the operating system on Windows and macOS. In this flow the operating system shows its own account picker. She selects her work account there, or signs in to one, and the broker issues the token. Nothing opens in a web browser during a brokered sign-in, and Claude Desktop never handles her password. All she has to do is choose the work account in the picker.